**The `generate` function and adjacent scalars**

`generate` is a function in `parser.ts`, within the partial JSON parser vendored in the Anthropic SDK for TypeScript (`@anthropic-ai/sdk`). One of the local changes to that file is that `generate` keeps adjacent scalars apart. A scalar is a single value such as a number, as opposed to an array or object. Consider this input, which has two numbers side by side with no comma:

```
[12 3]
```

Because `12` and `3` remain separate, the input still fails `JSON.parse`.